A retry of a refused Claude request can succeed and still cost the normal price. That happens with best-effort retries: when the credit token from the refusal fails, they go through without the discount, and a retry served that way is never credited afterward. To learn why fallback credit (Claude Platform beta, header `fallback-credit-2026-07-01`) didn't apply, record `usage.fallback_credit.status.reason` from the retry's response in your logs.